**What exactly makes a configuration a "clear loser" after the subset pass in a Claude latency sweep?**

There are two ways for a configuration (one combination of model, effort and thinking) to be dropped after the quick first pass.

The first is quality: it scores under the quality bar by more than the margin written in your decision rules, for example the quality noise plus a few points.

The second needs three conditions together: it is slower than another configuration by more than the noise, its quality is no better, and its cost is no lower. Noise here is the gap between two side-by-side runs of your current setup. A slower configuration that is cheaper or scores higher isn't dropped on speed.